**Do I have to keep polling my Managed Agents session to find out when something big happens?**

No. Claude Managed Agents (beta) offers webhooks, which notify you of major state changes so you don't have to poll. A session is a long-running interaction with an agent, and most of the real-time back-and-forth happens over its server-sent events (SSE) stream. Webhooks sit alongside that stream and cover the larger moments: for example, `session.status_idled` when the agent is waiting for input, or `session.status_terminated` when the session ends through an unrecoverable error or archival. Use the SSE event stream for live interaction, and subscribe to webhooks when you want to be told about major events.